A bioinformatician sees that her forecast run has a shell available and asks two things: can it look through her files that way, and can it download web pages with a script?

The Clinical Trial Forecast skill in Anthropic's anthropics/life-sciences repository answers yes to the first and no to the second. In its prompts, Read, Grep and Glob mean the file tools of the sub-agent doing the step: read a file, search file contents, and list files by pattern. A sub-agent with no such tools uses bash with cat, grep and ls.

Websites are another matter. The skill says never to reach them from code, whether by curl, python or any other command. Outside sources come only through the tools the person allowed at launch, such as a connector or web fetch.